**1M tokens of context, 128K tokens of output**

One million tokens of context and a maximum of 128K output tokens are the two size limits that Anthropic lists for Claude Fable 5.2. The first number is the context window, and the second caps the length of generated output. Anthropic positions this model for its users' hardest, longest-running technical work, such as a software migration that runs for hours.